**Editing `tools` in the middle of a Claude Fable 5.1 conversation**

An agent changes its `tools` list, resends a prior thinking block, and gets a 400 error. Altering `system` or an earlier message has the same result. This applied from September 1, 2026 to accounts new on or after August 31, 2026, a date measured by first use of any Claude model on the platform for Claude Models on Google Cloud (Google managed) and Amazon Bedrock. The source of the error is Claude Fable 5.1's check that nothing before a thinking block has changed.